**No proof yet, only a hunch that a former contractor copied an MCP tunnel token from our Claude Enterprise setup. Does a suspicion justify action, and what would the action be?**

Suspicion is enough. The leak response applies when you find a connect token or a setup token where others can read it, and also when you suspect that someone copied one. It handles one kind of exposed token, in this order:

1. Revoke the token.
2. Check the tunnel's certificates and tokens.
3. Deploy new connect tokens, which applies only if the leaked one was a connect token.

Check two cases first. A tunnel page with a **Beta** badge, a **Beta token**, or no **Connect tokens** section starts with the research preview response. If both kinds of token or anything else could be exposed, check the compromise criteria.